**"Workflow validation failed" in GitHub Actions**

"Workflow validation failed" is an error that you may see when using Claude Code in GitHub Actions. It typically occurs with reusable workflows, meaning GitHub Actions workflows that are called from other workflows. When the message appears, the first things to check are whether the workflow syntax is correct and whether all required parameters are passed.